Command by Asana, a product for managing large engineering teams, divides cycle planning between agents and people. Agents populate a team's unplanned board with tickets pulled from customer feedback and from comments in the team's feedback channel in Slack. People decide what moves from that board into the cycle. Command then predicts time to completion for the cycle with optimistic, balanced and conservative estimates. A ticket can be assigned to a person or to a coding agent, as Anthropic's September 29, 2026 article describes.